**Financial and operational KPIs compared in the portfolio-monitoring skill**

The portfolio-monitoring skill in Anthropic's anthropics/financial-services repository divides its key performance indicators (KPIs) into two groups. Both are metrics to track for a portfolio company, and both are to be adapted to the company's sector.

| | Financial KPIs | Operational KPIs |
|---|---|---|
| Number of listed items | Seven | Four |
| Subject | Earnings, cash, debt and spending | Customers, staff, future work and retention |
| Note on obtaining them | None attached to the list | Ask the user or infer from the data |

The financial group covers revenue versus budget in both $ and %, EBITDA and EBITDA margin versus budget, cash balance and net debt, the leverage ratio, the interest coverage ratio, capex (capital expenditure) versus budget, and free cash flow. EBITDA stands for earnings before interest, taxes, depreciation and amortization. The leverage ratio comes with its own formula, Net Debt / LTM EBITDA, in which LTM means the last twelve months.

The operational group pairs customer count with revenue per customer and employee headcount with revenue per employee. It then adds backlog or pipeline, and churn or retention rates.

Neither list settles the question of what suits a particular business. The skill instructs Claude not to assume sector-specific KPIs and to ask the user what matters for the company under review. Several financial items are measured against budget, and the skill has Claude always ask for the budget or plan when the user has not provided one.